Beautiful.ai MCP, the Beautiful.ai connector that builds and edits presentations in the chat, reviews its own slide output. Its Claude marketplace listing states that it "checks how each slide renders and fixes what looks wrong." The check is described as applying to each slide, and the correction is made by the connector.